Bottleneck detection, accessibility review and test generation each have a matching Claude Code subagent (a specialized reviewer or analyzer) in the recommendations of the claude-automation-recommender skill. When performance is critical, the skill names performance-analyzer to find bottlenecks. When a codebase is frontend heavy, it names ui-reviewer to review accessibility. When test coverage needs to grow, it names test-writer to produce tests. The skill is distributed in the claude-code-setup plugin of the anthropics/claude-plugins-official repository.